# Conversational AI and Claude Cowork: Two Ways of Getting Work Done

Anthropic draws a distinction between AI tools that answer questions and an agent that finishes a piece of work. Most AI tools, in Anthropic's description, are conversational. A person asks a question and receives an answer, and the exchange ends there. Whatever has to happen next to make the answer useful, such as building a deck, writing a doc, filling a spreadsheet or drafting an email, remains a manual job for the person who asked.

Claude Cowork is Anthropic's response to that leftover manual work. Anthropic calls it a knowledge work agent and described it as new in an article dated June 5, 2026. Users delegate the work to Claude, and the stated purpose is to leave them free to concentrate on problems that are more strategic and creative.

Two properties of Claude Cowork make this delegation possible. The first concerns where it runs and what it can reach. Claude Cowork operates in the Claude desktop app, where it can both read and write local files, and it works across connected apps like Slack and Google Drive.

The second concerns how far it takes a task. Anthropic says that Claude Cowork carries multi-step tasks through to real deliverables, meaning finished outputs of the kind that a conversational tool leaves the user to assemble. Those deliverables come with citations that point back to the actual files and messages involved.

In summary, the conversational pattern runs from question to answer, followed by manual assembly. The Claude Cowork pattern runs from a delegated task, through several steps across files and apps, to a deliverable with citations.